Enabling `claude.googleapis.com`, the service that serves the API for Claude Models on Google Cloud (Anthropic managed), gives the Google Cloud project a service agent. That service agent has role grants that must stay as they are. Remove them, and Claude Models on Google Cloud (Anthropic managed) stops working in that project.